`BetaToolRunner` is the object returned by `anthropic.beta.messages.toolRunner()` in the Anthropic TypeScript SDK (beta namespace). Iterate it with `for await` to process intermediate messages or control the conversation flow, then `await runner` for the final result. Below, `anthropic` is an `Anthropic` client and `weatherTool` is a runnable tool made with a helper such as `betaZodTool`.

```ts
const runner = anthropic.beta.messages.toolRunner({
  model: 'claude-sonnet-5-6',
  max_tokens: 1000,
  messages: [{ role: 'user', content: 'What is the weather in San Francisco?' }],
  tools: [weatherTool],
});

for await (const message of runner) {
  console.log(message);
}

console.log(await runner);
```